**Choosing a Claude model that can resume a turn**

An application that needs to pick up an unfinished turn with a resumption token has to run on a model that offers this. The choices are `claude-opus-4-8`, `claude-haiku-5-5`, `claude-sonnet-5`, `claude-sonnet-5-5`, `claude-sonnet-5-6`, `claude-opus-5`, `claude-opus-5-5`, `claude-opus-5-6`, `claude-mythos-5`, `claude-fable-5`, `claude-mythos-5-1`, `claude-fable-5-1`, `claude-mythos-5-2` and `claude-fable-5-2`. These are the supported models for Resumable Messages, the beta feature that Claude Platform offers under the header `resumption-2026-10-08`.